Testing went well for the makers of a construction scheduling tool, and site managers should soon be able to create accounts while adding the connector in Claude. Yet the developer can't submit the connector for review in the Claude Console, and he starts suspecting his server code.

The cause can lie in the organization's settings. He is setting up sign-up from your connector, which belongs to the Sign in with Claude beta and displays a dialog box offering **Continue with Claude**. A Console organization that has a data setting such as zero data retention, HIPAA readiness, or a customer-managed encryption key can't submit connectors in the Console. Those three are examples of such settings. If his organization has one, he contacts Anthropic support about the review instead. Signing in with Claude is prerelease software that might not be suitable for production use.